**Do model and token limit sit beside the ID, or somewhere deeper?**

*I'm new to Claude's Message Batches API and building the array in PHP. I put `model`, `maxTokens` and `messages` at the top level of each item, right next to my identifier. Is that the layout?*

Move them down one level. Every entry handed to `$client->messages->batches->create(requests: [...])` in the Claude PHP SDK has two keys: `customID`, your label for that request, and `params`, an array holding the message parameters. Those parameters are written in camelCase, so the token limit is `maxTokens`.

```php
$entry = [
    'customID' => 'req-1',
    'params' => [
        'model' => 'claude-opus-5-6',
        'maxTokens' => 1024,
        'messages' => $messages,
    ],
];

$batch = $client->messages->batches->create(requests: [$entry]);
```

`$messages` stands for your conversation array. The label key may also be spelled `custom_id`, but `customId` leaves the request without an ID.